In adaptive thinking, the decision about when to think, and for how long, belongs to the model. Claude Sonnet 5.6 supports no other thinking mode on the Messages API. That leaves a request two valid forms: drop the `thinking` field entirely (spelled `Thinking` in the C# and Go SDKs), or send it with the type `"adaptive"`, as in `thinking: {"type": "adaptive"}`. Turning thinking off is not possible, and neither is assigning a thinking budget. A request that attempts either breaks the model's rules and can come back with a 400 error.